# Design note: tokens, caching and context in Claude Code 2.1.260

**Scope.** This note collects the token-related changes in Claude Code 2.1.260 (September 3, 2026) for a team that runs very long sessions, some of them through a Claude apps gateway on Amazon Bedrock.

**Explaining cache misses.** A prompt-cache miss occurs when a request cannot reuse previously cached prompt content. The release added a likely cause for such misses in two places: the `/cost` command and the status line's `prompt_cache` field. Example causes are changed tool definitions, a changed system prompt, and a session that sat idle past the TTL (the cache's time to live). The value is a likely cause, so treat it as a lead rather than proof.

**Removing one source of misses.** On Claude Fable 5.1, the release improved `/effort` so that changing the effort level in the middle of a session no longer invalidated the prompt cache. The improvement was reported for Claude Fable 5.1 specifically, and the team should not assume it for other models.

**Using the full window.** Auto-compact, which condenses a conversation automatically as it grows, was improved for 1M-context models. Opus and Fable sessions were changed to compact shortly before the 1M-token limit. On very large contexts, recovery compaction stopped timing out at 10 minutes.

**Counting aborted requests.** On Amazon Bedrock, the Claude apps gateway had used a one-token request to count the input tokens of an aborted request. Version 2.1.260 replaced that with AWS's free CountTokens API, which needs this permission to be granted:

```text
bedrock:CountTokens
```

**Decision.** Grant `bedrock:CountTokens` as part of the gateway upgrade, and check `/cost` first when cache reuse drops.